Guidelines for the Specification Enhancement Proposal (SEP) process of the Model Context Protocol (MCP) were placed in `/docs/community/sep-guidelines.mdx`, and the project's full governance documentation went into `/docs/community/governance.mdx`. Together, these two files, associated with pull request #931, made up the reference implementation listed for the Process-type proposal SEP-932, "Model Context Protocol Governance". That proposal was created on 2025-07-08 and is preserved as it was accepted, without later updates.